**Design note: effort policy for a long-running agent on Claude Fable 5.2**

*Context.* The agent runs on Claude Fable 5.2 through the Claude Messages API. That model and Claude Mythos 5.2 target demanding reasoning and long-horizon agentic work, and this policy applies to both. Adaptive thinking is always on, so the effort parameter, which governs token spending, is our main control for thinking depth, latency and cost.

*Baseline.* We start at `high`, the API default. Most of the capability gain is already there, and improvements above it are uneven and task dependent.

*Moving up.* The `xhigh` level is built for long-horizon jobs, such as agentic and coding runs over 30 minutes with token budgets in the millions. We adopt it only for our hardest such work and only after measuring a gain. The `max` level removes every spending constraint except the output token limit. On Claude Fable 5.2 it is slower and more expensive than `xhigh`, often for a small gain, so we keep it for measuring the model's ceiling and for rare tasks where time and tokens don't matter.

*Moving down.* `medium` or `low` is acceptable wherever evals show that quality holds.

*Calibration.* Settings from Claude Fable 5.1 are not carried over. We run a new effort sweep on our own evals.

*Limits and style.* At `high` and above, `max_tokens` must be large, because it caps thinking and response text together. Reply length barely moves with effort on Claude Fable 5.2, so length and tone are handled in the prompt.

*Mid-conversation changes.* On supported platforms, a per-message `output_config` changes the level partway through a conversation while preserving the prompt cache.